# What Claude Code settings are and where they live

A Claude Code setting is a JSON key that changes the tool's behavior. Settings choose the model Claude Code starts with, determine what it may run without asking, block it from reading certain files, adjust its appearance in the terminal, and carry the rules an organization enforces.

Claude Code loads these keys from JSON settings files, and the location of a key matters as much as its value. The file that a setting is read from determines its scope, which is the group of people and projects the setting applies to: only you, everyone in a project, or everyone in your organization. Four files exist, one per scope:

- **User:** `~/.claude/settings.json`
- **Shared project:** `.claude/settings.json`
- **Project local:** `.claude/settings.local.json`
- **Managed:** `managed-settings.json` and other managed sources

An organization can additionally deliver managed settings from the claude.ai console. In these paths, `~/.claude` is the `.claude` folder in your home directory, while a bare `.claude` is the folder inside a project.

Every way of running Claude Code on your own machine shares these files. The terminal, the VS Code extension, the JetBrains extension and the desktop app read the same ones. A cloud session is the exception, because it runs on a different machine and reads only some of them.

A fifth file, `~/.claude.json`, has a similar name but a different job. Claude Code writes it for its own use, and you don't need to edit it. Inside are your account details, MCP server configurations, per-project state such as trust decisions, and the global config keys that the `/config` command writes for you.